**I assumed Anthropic's skill-building guide is only for people publishing skills to the public. I just want one for my own use, so can I skip it?**

That assumption is mistaken. "The Complete Guide to Building Skills for Claude," published on claude.com, addresses three audiences: people building a skill for themselves, for their team, or for the community. A skill here means a set of instructions, packaged as a simple folder, that teaches Claude to handle specific tasks or workflows. The guide says it covers everything needed to build effective skills, starting with planning and structure and continuing through testing and distribution. Practical patterns and real-world examples appear throughout, and the page lists it as a 31-minute read.